To catch inconsistencies before translated store content went live, every translation passed through a second check run by Claude Haiku 4.5. The translation itself came from the primary model, Claude Sonnet 4.6, and an upgrade to Opus 4.7 was planned. This two-model arrangement is the one that Anthropic's case study describes for Reversia, the Shopify translation platform, as of the time the study was written.